Some settlements go to the board whatever their size, such as those involving structural relief. The litigation-legal plugin captures special carve-outs like that one, together with the dollar ladder, under settlement authority. The points that trigger a reserve or a disclosure, reach the board/audit committee or call for escalation to the general counsel (GC) only are captured under materiality thresholds, where a disclosure checklist or reserve memo template serves as an example document. Both are asked in Pillar 1 of the in-house path of the `/cold-start-interview` skill in anthropics/claude-for-legal.